Ordinary Claude Code requests identify themselves as coming from Claude Code, and version 2.1.285 extended that identification to one more kind of request. For users who run Claude Code on Bedrock, Vertex or Mantle, the requests newly labeled as Claude Code are the start-up model checks that happen when the tool launches.